A retailer has opened a new sales region, and its operations script tries to label a Claude project with the region's name. Older regions are accepted, while the new one comes back with a `400`.

The script sets project tags through the Claude Admin API, which are in beta (header `ce-project-tags-2026-10-09`). Some tag keys take any value and others take only values on their list. The error code in `error.details.error_code` is `tag_value_not_on_list`, meaning this tag key takes only values on its list and the value sent isn't active there.

What to do depends on the value's history. If it isn't on the list, add it and then set the tag again. If the value is archived, an owner has to restore it. The retailer's new region was never listed, so the developer adds it and reruns the script.